**Which `fetch` does the SDK use, and who else is affected?**

A subtitle-translation service has a preferred HTTP implementation, published internally as `my-fetch`. The developer adding Claude wants its requests to use that implementation, and must decide whether the rest of the process should see it too.

Unless told otherwise, the Anthropic TypeScript SDK needs a global `fetch` function to be defined. There are two supported ways to substitute another one. The first is a polyfill, which assigns the implementation to the global:

```typescript
import fetch from "my-fetch";

globalThis.fetch = fetch;
```

The second leaves the global alone and gives the function to the client at construction:

```typescript
import fetch from "my-fetch";

const client = new Anthropic({ fetch });
```

Either satisfies the SDK. Since this developer only wants Claude calls to change, passing `fetch` to the constructor is the narrower edit.